You can retrieve a Claude Platform organization's default workspace through Get Workspace and still find it absent from a listing of the organization's workspaces. Both results are expected. The default workspace carries an ordinary identifier beginning with `wrkspc_` (workspace IDs look like `wrkspc_01JwQvzr7rXLA5AGx3HKfFUJ`), so a lookup by ID works. A listing shows it only on request, and the way to ask List Workspaces for it is `include_default=true`.